"A risk communicated early is a planning input. A risk communicated late is a fire drill." That line explains why waiting too long counts as a mistake in risk communication. Three other errors sit beside it: hiding an important risk among good news, speaking vaguely without specifying what, how long and why, and raising a risk with no mitigation plan attached. The list of four comes from the stakeholder-update skill, part of Anthropic's product-management plugin.